**I'm fairly new to Node and a teammate suggested the Patchstack plugin for Claude. If I use its setup skill on my app, am I right that it does more than look for vulnerable packages?**

Yes, the package check is one of three things it does. The "setup" skill in the Patchstack plugin sets up Patchstack in the current JS/Node project, which in your case is the Node app you are working in. As the Claude marketplace listing describes it, the skill checks the project's packages for known vulnerabilities and also adds runtime protection. Its third job concerns your account: it gives you one link to connect your Patchstack account.